**`screenshot` and `zoom` output: sizing belongs to the driver**

`screenshot` and `zoom` on Claude's beta computer toolset return a `BetaScreenshotResult`, which Claude reads as one image block. Neither the Python SDK nor the TypeScript SDK resizes a computer toolset's images. The Claude API rejects any image over the model's limits, so the driver, your code that operates the desktop, must size each image to fit before returning it.